Before starting deep debugging of a Zoom Video SDK integration on Windows, a developer can work through a short set of preliminary checks on matters such as credentials, lifecycle order and cleanup. The partner-built Zoom plugin for Claude supplies that checklist. In Anthropic's anthropics/knowledge-work-plugins repository on GitHub, it is the file `partner-built/zoom-plugin/skills/video-sdk/windows/RUNBOOK.md`, and its title is "Video SDK Windows 5-Minute Preflight Runbook."